Elena edits documentation in VS Code on a wide monitor. The chat and plans feel cramped, her personal instructions seem to be ignored, and she fears Claude sometimes reads files she hasn't saved.

Claude Code 2.1.349 touched each point. The `claudeCode.transcriptWidth` setting gained a `full` option, which lets the chat fill the panel in the new look. The plan tab now follows that setting in the new look too, so plans can be wider than before. For her instructions, a one-time notice appears when `~/.claude/CLAUDE.md` no longer loads because `CLAUDE_CONFIG_DIR` is set. Autosave also improved: it now saves a file before Claude reads it with simple shell commands such as `cat` or `head`, and before some `sed` edits. Elena sets the width to `full` and checks whether `CLAUDE_CONFIG_DIR` is set on her machine.